**We're about to run experiments on our creator video ads. Am I right that the Automations.app UGC plugin has something for planning how to measure them?**

Yes, that is the job of `ugc-attribution-testing`, one of the skills in the UGC Video Ads Skills - Automations.app plugin listed in the Claude marketplace. The skill builds a measurement plan for experiments on user-generated content (UGC) video ads. According to the listing, the plan has clear metrics, attribution windows, conversion definitions and "honest causal limits", meaning candor about how far the results can show cause and effect. The output is a plan, in keeping with a plugin that is instruction-only and has no built-in publishing.